A new key set takes effect against a leaked agent identity key only when receivers get it. In self-hosted Claude Managed Agents, receivers are the MCP servers and gateways that verify agent tokens, and they accept the leaked key until the new set reaches them. Ask each owner to fetch or paste the set now. The owner should confirm that every instance dropped the leaked key, and then revoke each session or credential issued for your tokens.